**I ticked the agreement box on the Claude Platform on AWS sign-up page, hit Continue, and got a banner: "Sign-up failed: Failed to enable OutboundWebIdentityFederation". Do I have to start over?**

When this banner shows up on your first submit in the AWS Console, click **Continue** again. The message refers to outbound web identity federation, an account setting that Claude Platform on AWS depends on, and its IAM enablement can take a moment to take effect.

Once sign-up is underway, the page shows a **Sign-up in progress** banner. Stay on the page while AWS handles the AWS Marketplace subscription, which takes a few minutes, and you'll be redirected automatically.